The `bump-plugin-shas` action from anthropics/claude-plugins-community delivers its results as one pull request. It commits every bump that passed validation to the branch given by `pr-branch`, which defaults to `bump/plugin-shas`, pushes that branch, and then opens or updates a single PR. The PR body links back to the workflow run, which serves as the validation evidence. The `base-branch` input defaults to the repository's default branch.